**Okay, I've got math-olympiad installed. I'm guessing I can just ask in plain language and it kicks in by itself?**

That's right. The usage example for Anthropic's math-olympiad plugin for Claude Code is an ordinary prompt:

```
> Solve this IMO problem: [statement]
```

Replace `[statement]` with the text of the problem. The plugin's skill auto-triggers, meaning it activates from the wording of the request, on terms such as "IMO", "Putnam", "olympiad" and "verify this proof". The plugin's README ends that list with "etc.", so these four are examples and not the full set. A request that mentions a Putnam problem, or asks to "verify this proof", would trigger the skill as well.